**Design note: three kinds of credit around Claude Code subscriptions**

Individual Pro, Max, and Ultra subscribers who use Claude Code meet three things called credits, and each follows its own rule.

*Usage credits* extend the subscription beyond its limits once they are enabled. A Pro subscriber can continue after reaching the five-hour session limit or the weekly limit. A Max subscriber can continue after the five-hour session limit, the general weekly limit, or the separate weekly limit for Fable. An Ultra subscriber can continue after the general weekly limit or the separate weekly Fable limit.

*API credits* are purchased through a Claude Console account. Claude Code presents them as a way to keep working, and a subscriber who accepts is billed at standard API rates, apart from Pro, Max, or Ultra pricing. Declining the offer and waiting for the usage period to reset keeps everything within the plan.

*Monthly API credits included with Max and Ultra* are not usable in Claude Code or the Claude apps, and they can't serve as usage credits.

Because the first two are controlled separately, restricting Claude Code to the plan allocation takes two actions. Removing the API credit prompt means running `claude auth logout`, then `claude auth login`, and authenticating with plan credentials only, with no Claude Console credentials added. That login doesn't stop usage credits, which Claude Code can still spend while they are on. Turning them off in Settings > Usage is the second action.